**`ANTHROPIC_API_KEY` and `ANTHROPIC_AUTH_TOKEN` in the Anthropic Terraform provider**

`ANTHROPIC_API_KEY` and `ANTHROPIC_AUTH_TOKEN` are environment variables that can supply the Anthropic Terraform provider's credential. They matter only when the provider block sets none of `profile`, `api_key` or `auth_token`. With both exported, `ANTHROPIC_API_KEY` wins, because the provider stops at the first credential it finds and checks that variable earlier. Either variable takes priority over three later options, which the provider tries in this sequence: the profile named by `ANTHROPIC_PROFILE`, the federation environment variables, and the active profile.